One custom image or none: that is the build work for a Claude Enterprise MCP tunnel when a TLS-intercepting forward proxy leaves the tunnel client's connections uninspected. The count is one if the install uses a setup token (or the setup component created the running install's CA), and the image that needs the forward proxy's certificate authority (CA) is `tunnel-gateway`. It drops to zero if you bring your own certificates and have no setup token. This inspection choice is named "Exempt the tunnel client".